**Collecting subagent reports and questions from the session stream**

An application that shows users each subagent's findings as they reach the lead agent doesn't have to open every child thread. In Claude Managed Agents (beta), reports and questions sent from a subagent to the primary thread's agent surface on the session-level stream, also called the primary thread. The message sits in `content`, and the sender is identified by `from_agent_name` and `from_session_thread_id`. Filter that stream for events of type `agent.thread_message_received`.